**Q: Polling only tells me a dream is running. Can I watch what it's actually doing?**

Yes, through the dream's `session_id` field. A dream, the asynchronous memory-store reorganization job that you start with the Claude API's beta `POST /v1/dreams` endpoint (header `anthropic-beta: dreaming-2026-04-21`), is run by a session of its own. The `session_id` field gives that session's ID, in the form `sesn_...`. Stream the events of that session and you can follow what the dream reads and what it writes. The field is `null` if the session hasn't started, so check for a value before streaming. This ID is separate from the `session_ids` in `inputs`, which name the past sessions whose transcripts the dream reads.